**I skimmed the tool list for MyGeotab MCP and saw nothing for media. It doesn't have any tools for that, does it?**

It does have them. Two of the 24 tools on the MyGeotab MCP listing in the Claude marketplace are named for media: `DownloadMediaFile` and `GetMediaUrl`. They are easy to miss because the list is alphabetical and the two names sit apart. `DownloadMediaFile` comes just after `DismissFaults`, while `GetMediaUrl` appears further down, after `GetHosRuleSets`. MyGeotab MCP is the plugin that brings a fleet's live data from MyGeotab into Claude, and its listing gives these two media tools by name only.